To see sample traces before instrumenting anything, or to learn the rules for counting tokens in Claude Platform tracing, start in one place. The same place states the content modes with their limits and compares the coverage of SDK tracing with that of API tracing. It is the OpenTelemetry overview, published at `https://platform.claude.com/docs/en/manage-claude/opentelemetry.md`.